A data team's dashboard is meant to list every shell command, file operation and MCP server call that an agent makes, along with how each call was evaluated. At present the MCP calls are missing from the list.

Claude Managed Agents (beta) reports the two kinds of call under different event types:

| Tool kind | Call | Result |
| --- | --- | --- |
| Prebuilt agent tool (bash, file operations and so on) | `agent.tool_use` | `agent.tool_result` |
| MCP server tool | `agent.mcp_tool_use` | `agent.mcp_tool_result` |

The dashboard has to handle both rows. Each of the two call events carries `evaluated_permission` and usually `evaluation`, which show how the call was evaluated. The Java and PHP SDKs name the first field `evaluatedPermission`; C# and Go use `EvaluatedPermission` and `Evaluation`. Since `evaluation` is usual and not guaranteed, the dashboard should tolerate its absence.